**Two scripts, only one shareable result**

The preserved-thinking scripts for the Claude API differ in what their results reveal. The replay probe `drop_block_probe.py` writes `--json` output without message content, shareable after a search for part of your key or token. The other script explains each mismatch between consecutive captured requests by quoting the text that changed, which can come from a system prompt, a tool description or a message. Those quotes make its output unsafe to pass along. That script is `prefix_diff.py`.